**Keeping the key out of the notebook cells**

Ingrid, a research assistant, has been typing her API key straight into cells and editing the model name in several places. She also wonders where the beta settings belong.

The Claude Cookbook notebook on Claude Skills (October 14, 2025) uses the anthropic Python SDK with a `.env` file in the parent directory:

```python
import os
from pathlib import Path
from anthropic import Anthropic
from dotenv import load_dotenv

load_dotenv(Path.cwd().parent / ".env")
API_KEY = os.getenv("ANTHROPIC_API_KEY")
MODEL = os.getenv("ANTHROPIC_MODEL", "claude-sonnet-4-6")
client = Anthropic(api_key=API_KEY)
```

`load_dotenv` loads the file, and `os.getenv` reads both values, with `claude-sonnet-4-6` as the default when `ANTHROPIC_MODEL` is unset. The beta headers for Skills are not set on the client. They are added per request when Skills are used, through the `betas` parameter of `client.beta.messages.create()`.